Debate students practicing rebuttals are supposed to see how Claude weighed each argument. The coach's app requests adaptive thinking, and thinking blocks do show up in the stream, yet they contain no words. The developer has rechecked the event handler twice.

The handler may be fine. The `thinking` parameter of the Claude API has a `display` field, and it defaults to omitted on Fable 5/5.1/5.2, Mythos 5/5.1/5.2, Opus 4.7+ and Sonnet 5+. Omitted means empty thinking text. Summarized thinking is an opt-in, set with `"display": "summarized"`, as in this Python SDK call:

```python
with client.messages.stream(
    model="claude-opus-5-6",
    max_tokens=64000,
    thinking={"type": "adaptive", "display": "summarized"},
    messages=[{"role": "user", "content": "Rebut this claim about school uniforms"}]
) as stream:
    for event in stream:
        if event.type == "content_block_delta" and event.delta.type == "thinking_delta":
            print(event.delta.thinking, end="", flush=True)
```

On Claude Opus 5.6 and Claude Sonnet 5.6, each summary arrives only when its thinking block finishes.